Output format is the prompt part that tells Claude what its reply looks like. It covers matters such as length and whether Markdown, the markup syntax for things like bold text and lists, is allowed. In an app on Claude Platform, it answers a colleague's likely questions: "How long should it be? Can it have bold text or a list?" Output format is written as instructions, and it sits beside context and constraints as one of the three parts of a clear, direct prompt.